Count 15 days from the first run that shows the `status`: that is the waiting period when the Compliance API's Security posture endpoint reports `failed` with a `null` `current_value` and you have stored no `control_failed` attestation for the control. If no activity arrives in that time, store a placeholder (a stand-in for what your store lacks) and flag it. A first run for the organization skips both the wait and the review. The daily check calls this a row 11 mismatch.